A total of 16,384 bytes is the ceiling for all header names and values combined on an Anthropic telemetry destination. Within that total, up to 20 headers are allowed. Each value must be printable ASCII, no longer than 4,096 characters, with no leading or trailing space. Each name is limited to 128 characters, and a pair of names distinguished only by letter case is not permitted. These limits apply to `headers_wo` on `anthropic_telemetry_destination` in the Anthropic Terraform provider.